`claude_published_artifact_restored` is an activity type returned by the Compliance API endpoint `GET /v1/compliance/activities`. It records that a published artifact which Anthropic had unpublished was made available again by Anthropic. The activity reverses any `claude_published_artifact_deleted` activity recorded for the same artifact. The string field `claude_published_artifact_id` identifies the artifact, and the record also has an `actor` along with optional `id`, `created_at`, `organization_id` and `organization_uuid` fields.